Deploying a webhook-started provider from anthropics/claude-quickstarts, for example `vercel/` or `cloudflare-worker/`, requires the `env_...` ID of the shared self-hosted environment. Where to put the value, and how to begin a test session, is covered in that provider's own README. The value itself comes from the lockfile that `ant apply .` leaves in `webhook-demo/`, under the entry for `./environments/webhook-demo.yaml`. It is read out of `claude-lock.json` with `jq`:

```sh
jq -r '.resources["./environments/webhook-demo.yaml"].id' claude-lock.json
```